A resuming request, in the Claude API's beta Resumable Messages feature, is a request that continues a paused turn. Its input charge covers more than the original prompt, because any earlier output from the turn that the model sees is billed as input. That includes the incomplete block, meaning the block that was unfinished when the turn paused, and its tokens count toward `input_tokens`.